**The MCP Inspector CLI error envelope and exit codes**

The error envelope is a single JSON line that the MCP Inspector CLI writes to stderr on any non-zero exit. It accompanies the exit code, and every non-zero code maps to a stable failure class, so a caller can branch on why a run failed without scraping prose. An authentication failure looks like this:

```json
{"error":{"code":"auth_required","message":"Unauthorized","status":401,"url":"https://api.example/mcp"}}
```

Since the envelope occupies one line, appending `2>&1 | tail -1 | jq .error` to the command extracts it.